`$REGISTRY/cma-egress:$TAG` is the image built in the first of five ordered steps that install the egress gateway, the proxy between sandboxes and the internet, for self-hosted Claude Managed Agents on Kubernetes:

```bash
docker buildx build --platform "$PLATFORM" -f kubernetes/egress/Dockerfile -t "$REGISTRY/cma-egress:$TAG" --push .
```

Next you create the certificate authority and the gateway key. The third step removes the sandboxes of earlier sessions and permanently deletes every session's `/workspace` files, so copy what you need beforehand. The fourth step turns on the server's side, and the fifth turns on the sandboxes' side.